**Q: I looked for `anthropic.GenerateSchema` after seeing `GenerateSchema` in a coworker's Claude tool code. Where does it come from?**

It's a generic helper that you define in your own program. It uses the `github.com/invopop/jsonschema` package to reflect a zero value of a struct type and returns the `anthropic.ToolInputSchemaParam` that the Anthropic Go SDK uses as a tool's input schema:

```go
func GenerateSchema[T any]() anthropic.ToolInputSchemaParam {
	reflector := jsonschema.Reflector{
		AllowAdditionalProperties: false,
		DoNotReference:            true,
	}
	var v T

	schema := reflector.Reflect(v)

	return anthropic.ToolInputSchemaParam{
		Properties: schema.Properties,
		Required:   schema.Required,
	}
}

type GetCoordinatesInput struct {
	Location string `json:"location" jsonschema_description:"The location to look up."`
}

var GetCoordinatesInputSchema = GenerateSchema[GetCoordinatesInput]()
```

Struct tags carry each field's JSON name and description. Set the generated value as `InputSchema` on an `anthropic.ToolParam`.